Dispatchers at a courier firm can message a route-planning agent while it looks up traffic. The developer's shortcut appends whatever they type to the output of the pending lookup. "Skip the bridge" then gets flagged or ignored.

The shortcut puts user text inside a `tool_result` block, which should never be done with Claude Sonnet 5.5. The model is trained to resist indirect prompt injection (malicious instructions arriving through tool results and other content it reads), and this is the placement it misreads most often.

Deliver the words as a user turn instead. In the user message that carries the tool results, add them as a text block after the last `tool_result`:

```text
user message:
  tool_result block (traffic lookup)
  tool_result block (depot lookup)
  text block: "Skip the bridge"
```

Each `tool_result` then holds only the tool's output.